**Q: How long should my polling loop expect to see `pausing`, and what else is in that status object?**

On a self-hosted Claude Managed Agents server, the response to a pause request shows `status.type` as `pausing`. Keep retrieving the agent until the value becomes `paused`, which usually happens within 30 seconds.

Next to `type` sits `paused_reason`, with three fields: `type` gives the kind of reason (`manual` here), `paused_by` identifies who paused the agent, and `paused_at` holds the timestamp. This is the `status` object from a pause response:

```json
{
  "type": "pausing",
  "paused_reason": {
    "type": "manual",
    "paused_by": { "type": "api_actor", "api_key_id": "server" },
    "paused_at": "2026-11-30T19:47:31.371070Z"
  }
}
```

Even at `paused`, some sandboxes can still be running, so check containers or pods as well.